# Parsing an Entry Bundle Safely in Python

`GET /v1/compliance/transparency_log/tile/entries/{index}` returns an entry bundle from the Access Transparency transparency log (beta, part of the Compliance API). The body is `application/octet-stream`: consecutive leaf entries, each preceded by its length as a big-endian `uint16`.

Every entry has two parts. The first byte is the schema version. The remainder is RFC 8785 (JSON Canonicalization Scheme) JSON holding that version's fixed set of required and optional fields, taken from the event exactly as the Activity Feed serves it.

```python
import hashlib
import json

KNOWN_VERSIONS = {0x01, 0x02}
EVENT_TYPES = {"anthropic_access", "cmek_preserve"}

def read_bundle(data):
    pos = 0
    while pos < len(data):
        size = int.from_bytes(data[pos:pos + 2], "big")
        entry = data[pos + 2:pos + 2 + size]
        pos += 2 + size
        if entry[0] not in KNOWN_VERSIONS:
            raise ValueError("unknown leaf version")
        leaf = json.loads(entry[1:])
        if leaf["type"] not in EVENT_TYPES:
            raise ValueError("not an Access Transparency type")
        yield entry[0], leaf, hashlib.sha256(b"\x00" + entry).digest()
```

1. **Check the version on each entry.** Leaves never change and keep their version for good, so one log can mix versions. Once the log moves to a version, every new leaf gets it until the next one starts, so a `0x02` leaf without `user_profile_id` is normal.
2. **Refuse what you do not recognize.** An unknown version byte is grounds for rejection, as is a `type` outside the two listed. New fields, event types and rules ship under a new byte, and leaves already in the log do not re-hash.
3. **Hash the whole entry.** The RFC 6962 leaf hash is `SHA-256(0x00 || entry)`, with the version byte inside `entry` and the length prefix outside it. When you combine two child hashes, the interior formula is `SHA-256(0x01 || left || right)`.